**Checking before I wire this up: in the Claude Compliance API, a group's members sit under the group's own path, with `/members` on the end?**

Yes. The endpoint is named List Compliance Group Members, and it is a `GET` request nested under the group:

```
GET /v1/compliance/groups/{group_id}/members
```

The `group_id` segment in the middle of the path identifies the group, and the call lists the members of that group. Keep the `/members` suffix when you build the URL. Without it, the path becomes `/v1/compliance/groups/{group_id}`, which is Get Compliance Group, the Claude Compliance API endpoint that retrieves the group itself.